# Field guide to new notices and warnings in Claude Code 2.1.319

Release 2.1.319 added several messages to Claude Code and to the Claude apps gateway. Each entry gives the place where the message appears and what prompts it.

**Operator's sign-in message**
*Where:* the gateway's browser verification page and Claude Code's sign-in screen.
*Cause:* the gateway operator has defined a message in `login_notice`, an optional gateway setting.

**Warning that a claude.ai login has ended**
*Where:* Claude Code.
*Cause:* the claude.ai login ended and Claude Code continued on the sign-in from `ant auth login`. Usage on that sign-in is billed to your Claude Console organization.

**Line naming the billed organization**
*Where:* Claude Code's startup.
*Cause:* a case in which Claude Code uses the sign-in from `ant auth login`. The line names the Claude Console organization that is billed.

**Policy warnings about `desktopHome`**
*Where:* start-up of the Claude apps gateway.
*Cause:* a policy has no `desktopHome` and depends on `coworkTabEnabled: false` or on `chatSessionRetentionDays`. The warnings were introduced ahead of Claude Desktop's November 10 change.

**Custom model id warning**
*Where:* boot of the Claude apps gateway.
*Cause:* a case in which a custom model id that one policy lists by name is also allowed by the `availableModels` of another policy.

The first three messages reach developers who sign in to or start Claude Code. The last two come from the gateway as it starts.